Section 2, Grant of Copyright License, in the Anthropic SDK for Rust's Individual Contributor License Agreement v2.2 has the Contributor license their work to Anthropic, PBC and to recipients of software it distributes. The license is "perpetual, worldwide, non-exclusive, no-charge, royalty-free, irrevocable," subject to the Agreement's terms and conditions. It permits reproducing, preparing derivative works of, publicly displaying, publicly performing, sublicensing and distributing the Contributions and such derivative works.